An integration test for a parking-permit service creates a throwaway assistant on every run, and the leftovers have been piling up. The developer wants a final step that retires the assistant and fails loudly if that step goes wrong.

For a Claude Managed Agents agent, which persists after creation, the Anthropic Go SDK offers `client.Beta.Agents.Archive`. Its arguments are the context, the ID of the agent, and an `anthropic.BetaAgentArchiveParams{}` value with no fields filled in:

```go
_, err = client.Beta.Agents.Archive(ctx, agent.ID, anthropic.BetaAgentArchiveParams{})
if err != nil {
    panic(err)
}
```

The method returns a result along with an error. The test cares only whether archiving succeeded, so `_, err =` throws the result away and the `if` inspects `err`. Outside such a test, an agent is meant to be created once and referenced by its stored ID, not created in the request path.